A ferry operator powers down its harbor-office server every night, and the timetable agent's Python process dies mid-job. The developer's workaround is a script that copies the agent's memory files somewhere safe just before shutdown.

The worker handles this itself if it is stopped properly. In a self-hosted sandbox for Claude Managed Agents, memory store contents are copied in for the session and changes sync back to Anthropic. An `EnvironmentWorker` whose task is cancelled stops its in-flight work item and uploads changed memory files before exiting. Killing the process takes that chance away.

```python
task = asyncio.create_task(worker.run())
loop = asyncio.get_running_loop()
for signum in (signal.SIGINT, signal.SIGTERM):
    loop.add_signal_handler(signum, task.cancel)
with contextlib.suppress(asyncio.CancelledError):
    await task
```

Either signal now triggers `task.cancel`. The `await task` line waits while the worker finishes its cleanup, and `contextlib.suppress` absorbs the resulting `asyncio.CancelledError`. The nightly shutdown should send `SIGTERM` and let the process exit.